The `thread_fingerprint_mismatch` error, returned with status 400, tells a caller that a request in a message thread (beta, Claude Messages API) altered a fixed field. Fixed fields are settings such as `model`, `thinking` and `tool_choice` that must match across all requests of one thread. The error names the fields that differ. When the change is intended, the existing thread cannot take it: send the full conversation with the new value in a request marked `"thread": {"type": "create"}`, which opens a new thread.